Moving one email to the TRASH folder in the Zoom Mail API takes a POST to the `/trash` sub-path (`trash_email`), and moving it back out takes a POST to `/untrash` (`untrash_email`). An update is also a POST, to `/modify` (`update_email`). Reading the email uses GET (`get_email`) and deleting it uses DELETE (`delete_email`), with no sub-path. The Zoom plugin's Mail reference builds all five operations on `/emails/mailboxes/{email}/messages/{messageId}`.